**Timeline of Approvals and Durations in the NIH/FDA Protocol Template**

The NIH/FDA template included with Anthropic's clinical-trial-protocol skill (anthropics/healthcare repository) ties several obligations and measurements to points in the life of a trial.

**Institutional review.** Each engaged institution must have a current Federal-Wide Assurance (FWA), which the Office for Human Research Protections (OHRP) issues. The institution must provide the protocol, the associated informed consent documents and the recruitment materials to an appropriate Institutional Review Board (IRB) or Ethics Committee (EC) registered with OHRP for review and approval.

**Before the first participant is enrolled.** Both of the template's example compliance statements require that the IRB has approved the protocol as well as the consent form.

**When enrollment opens.** Study Duration, a Synopsis field estimated in months, starts counting here.

**During each participant's involvement.** Participant Duration measures how long an individual takes to complete all participant visits.

**When the protocol needs to change.** Under either example statement, the IRB reviews and approves an amendment before the changes are implemented. The second statement adds an assurance from the Principal Investigator. A deviation or change needs prior agreement from the Investigational New Drug (IND) or Investigational Device Exemption (IDE) sponsor and the funding agency, together with documented IRB approval, except where it is necessary to eliminate an immediate hazard to trial participants. That statement commits the trial to International Conference on Harmonisation Good Clinical Practice (ICH GCP), the applicable US Code of Federal Regulations, and the Terms and Conditions of Award of the NIH Institute or Center funding the work.

**When data analyses are complete.** Study Duration ends at this point.